`stop_reason` doubles as a retry hint after on-demand compaction (Claude API beta `compact-2026-09-04`) fails to return its signed `compaction` block. The value suggests whether the summarization request should be resent with more room or with fewer messages. A cut-off summary, reported as `max_tokens`, calls for more room, while `model_context_window_exceeded` means the summarization prompt did not fit. A retry is optional, since the conversation may carry on without a summary.